**Writing a one-line blurb for a campus model catalog**

A university's research computing office keeps an internal directory of AI models so that departments can find one suited to their field. The developer maintaining it needs a short description for Claude Mythos 5, since both the virology group and the network security lab keep asking which Claude model is aimed at their work.

Anthropic describes Claude Mythos 5 as its "most capable model for cybersecurity and biology research", which names both groups' fields. The model also carries the label "Verification required", and the directory entry should show that label next to the blurb. It means that only organizations verified through Anthropic's verification programs, such as the Cyber Verification Program, can use the model.

A complete entry holds the tagline, the label, the Claude API ID `claude-mythos-5`, and a note that access is requested by applying to the program covering the use case.